**Relinking steps for a connection with a refresh token**

Relinking a Linked billing customer whose connection has a refresh token takes three steps in Claude Platform OAuth (beta):

1. Unlink the customer if the profile shows as **Linked**.
2. Send the customer to approve again with their existing user profile and the same scope, which includes `offline_access`.
3. Store the new `connection_id` and the new OAuth tokens in place of the earlier ones.

The profile then shows as **Linked** again.